# Questions about keys that change meaning in the MCP Inspector TUI

Several keys in the TUI, the terminal client of the MCP Inspector, act differently depending on what is on screen.

**What does `Esc` do?**
With nothing open it exits the TUI, as `Ctrl+C` does. An open dialog is closed first. While a list is being filtered with `/`, `Esc` clears the filter, whereas `Enter` keeps it. In a URL elicitation, a dialog where the server presents a message and a URL, `Esc` cancels the request.

**Is `d` always disconnect?**
No. In normal navigation `d` disconnects and `c` connects to the selected server. Inside a URL elicitation dialog `d` declines the server's request.

**Why did `o` open a browser instead of the Console tab?**
A URL elicitation dialog was showing. There `o` opens the URL in the browser, limited to http and https, and `Enter` then reports the step done.

**How is a value taken out of the terminal?**
`+` brings the details pane to full screen. In a details dialog, `y` copies the value and `w` writes it to a file. The `w` key also saves the result of a tool.

**Where is the complete key list?**
`?` toggles the keybinding help, and it includes the keys specific to whichever tab is active. It is available whenever no dialog is open.